**Q: The action's comments used to come from claude[bot], and now they show up under some other account. What controls that name?**

The authentication that the workflow uses controls it. Claude Code Action (`anthropics/claude-code-action`) posts comments as claude[bot] when it runs with its built-in authentication. If the workflow provides a `github_token` input, the action authenticates with that token instead, and comments appear under a different username.

To get claude[bot] back, remove `github_token` from the workflow file, unless you are using a custom GitHub App. The username also matters for the `use_sticky_comment` feature, which only works with claude[bot] authentication.